An escape-room franchise started with Anthropic's ready-made spreadsheet capability, and follow-up questions worked well. The developer has now uploaded the company's own puzzle-scheduling instructions and expects to rewrite the session code.

No rewrite is needed. Both are Agent Skills in the Claude Messages API, both need the code execution tool, and reusing a container works with the two types alike. The `container` object keeps its shape, with only the Skill entry changing. In the Python SDK, a follow-up with the Anthropic `xlsx` Skill passes:

```python
container = {"id": response.container.id, "skills": [{"type": "anthropic", "skill_id": "xlsx", "version": "latest"}]}
```

A custom Skill, for example when resuming after a `pause_turn` stop reason, passes:

```python
container = {"id": response.container.id, "skills": [{"type": "custom", "skill_id": "skill_01AbCdEfGhIjKlMnOpQrStUv", "version": "latest"}]}
```

Anthropic Skills use short names as IDs, while custom Skills use generated IDs and are private to the workspace. Dropping `id` from a `pause_turn` continuation starts a new container and loses the turn's earlier files.